# Worked Example: From Sales Table to Dashboard with Claude's Data Plugin

This hypothetical walkthrough follows an analyst who must report on regional sales using Data, a plugin found at claude.com/marketplace/plugins/data in the Claude plugin marketplace. The plugin makes Claude a data analyst collaborator, and it puts dataset exploration, optimized SQL for any dialect, publication-quality visualizations and interactive dashboards in a single package. It offers six slash commands, which are instructions that start with `/`, and the analyst here happens to use all of them. The order shown is one reasonable sequence.

**Step 1.** The analyst runs `/explore-data` on the sales table to profile it.

**Step 2.** A question about which regions grew goes to `/analyze`.

**Step 3.** The analyst wants a query for the regional totals and asks `/write-query` for the SQL.

**Step 4.** For a figure in the written report, `/create-viz` produces a visualization in Python.

**Step 5.** Regional managers want to look through the numbers themselves, so the analyst uses `/build-dashboard`. The result is an interactive HTML dashboard that contains filters and charts.

**Step 6.** Before anything is sent, the analyst runs `/validate`, which performs quality assurance (QA) on the analysis. This check is meant to catch problems while they can still be fixed, before stakeholders see the results. Two examples that the plugin's listing names are survivorship bias, where conclusions rest only on the cases that remained in the data, and incorrect aggregation, where values are grouped or combined wrongly.